**Managed Agents API: home of self-hosted memory stores**

The Managed Agents API, part of the Claude API, is where memory stores in self-hosted sandboxes are offered. With this feature, a session on a self-hosted environment attaches up to 8 memory stores, and your own worker downloads and syncs them. Its status is beta on every model. A session on `claude-opus-5-6` and a session on `claude-haiku-4-5-20251001` both use it as a beta feature, with the header `managed-agents-2026-04-01`.